A small architecture firm runs its project-file search server for Claude Enterprise with containers on one host, without Kubernetes. Its developer has pointed the tunnel at the office's outbound proxy, and the only verification notes a colleague left use `kubectl`.

An MCP tunnel stack deployed with Docker Compose has its own connection check. From the deployment directory, she runs:

```bash
docker compose logs tunnel-client | grep -E "relay authenticated|at capacity"
```

The command reads the log of the tunnel client, the component that connects to Anthropic, and keeps two kinds of lines. A `relay authenticated` line shows that Anthropic accepted the connect token, and those lines should list her route names. An `at capacity` line should not appear. Once the output matches, she completes verification of the forward proxy setup by testing the tunnel with a tool call.